**Review comments on a draft governance summary for the MCP Inspector V2 Working Group**

A contributor drafted this summary of how the Inspector V2 Working Group (WG), part of the Model Context Protocol (MCP) community, makes decisions:

```text
1. Leads: Cliff Hall, Ola Hungerford, Bob Dickinson, Tobin South.
2. Leads decide technical design.
3. Leads may close in-scope SEPs without explanation.
4. Additive spec changes need only WG consensus.
5. Leads approve new members and scope expansion.
```

**Line 1.** There are three WG Leads: Cliff Hall (Futurescale), Ola Hungerford (Nordstrom) and Bob Dickinson (TeamSpark.ai). All three are Maintainers with ongoing terms. Tobin South (Anthropic) should be listed as a Member.

**Line 2.** Technical design within scope is decided by WG consensus. The Leads' autonomous decisions include meeting logistics, scheduling and the prioritization of proposals within the WG.

**Line 3.** Leads do triage and close in-scope SEPs (numbered MCP proposals, such as SEP-2149) autonomously, but they must document the rationale.

**Line 4.** Consensus is only the first step. An additive spec change then goes to the Core Maintainers for approval. Please add a line for breaking or fundamental spec changes, which need WG consensus, Core Maintainer approval and wider review.

**Line 5.** Both halves need correcting. WG Member sponsors approve WG Members, and expanding the group's scope requires Core Maintainer approval.